# Four Questions to Ask Before Resending a Refused Claude Fast Mode Request

Some teams skip both built-in fallback methods and write the retry themselves: detect the refusal, pick another Claude model, send again. When the original request ran in fast mode, work through these questions in order as you build the second request.

**1. Do I have fast mode on the fallback model?** If not, delete `speed`, and the retry runs at standard speed. If so, you may keep `speed`, provided the retry also carries any beta that fast mode needs.

**2. Does the retry rely on a credit token?** The direction of the edit matters. Taking `speed` out leaves the token valid. Putting `speed` into a retry does not, so a plan to upgrade a standard request to fast speed on the second try gives up the token's validity.

**3. Am I on Claude Models on Google Cloud (Google managed)?** Leave the `fast-mode-2026-02-01` beta out. Fast mode works there without it, and a standard-speed request that includes it fails with a 400 error, which is exactly the request you produce by deleting `speed`. The advice also covers client-side fallback, because the SDK middleware's retry would send the beta again.

**4. Am I on Microsoft Foundry?** Fast mode on Foundry has model IDs of its own, so check the name that you send. Point each fallback at a deployment of a different model, with no `-fast` in it. Client-side fallback on Foundry follows the same rule.